**Claude Tag setup is done by an admin**

Claude Tag is set up on the admin side: an Owner does it once, starting at `claude.ai/admin-settings/claude-tag`. The per-user setup of the earlier Claude in Slack, in which each person individually linked a claude.ai account, no longer applies. The admin provisions the team's single Claude identity and sets what it can reach in each Slack channel. Users who already linked an account keep that connection, which powers their direct messages with `@Claude`.